A team that wants to hand actual tasks to Claude from a Slack conversation, with Claude drawing on company tools and on what has been discussed nearby, is looking for Claude Tag. Three traits define the experience: Claude has an identity of its own, it retains relevant details from the channels where it is present, and it is able to follow up by itself. Mentioning @Claude brings it in. Team and Enterprise plans have the feature as a beta.